Well-known shared issuers, for Claude API federation rules, are GitHub Actions, GitLab, Buildkite, Terraform Cloud and Google. A workload identity federation rule on one of these issuers must constrain tenant identity. It can do so in three ways: with an identity-bearing claim, with a tenant-pinning subject prefix such as `repo:YOUR_ORG/...`, or with a CEL condition that references one of those identity claims, for example `claims.repository_owner`. The beta Update Federation Rule endpoint applies this requirement.

```json
{
  "match": {
    "condition": "claims.repository_owner == 'YOUR_ORG'"
  }
}
```